**Reference: what happens to work in progress in Claude Desktop v20.12914.0**

Claude Desktop v20.12914.0 (2026-12-31) defined how ongoing work reacts to five events in third-party (3P) deployments.

**The model list changes.** A changed `inferenceModels` list reached a running app without a restart, unless a setting that needs one changed too. Running work kept its model until it ended, even a model that had been removed.

**An enforced restart comes due.** After `relaunchEnforcementHours`, which was 24 if unset, the restart waited up to 6 hours for uploads, imports, and Terminal commands. It waited up to 6 more while a Mac's keychain was locked, not counting sleep. Changed settings could apply that much later. With `0`, the restart didn't wait for these.

**The user reaches `inferenceMaxTokensPerWindow`.** Claude finished the message it was writing and the steps in it, so usage could go somewhat over the limit. It still stopped at once over SSH, in WSL, with a message waiting, or with background work running. A `custom3p_token_limit_reached` record went to the OpenTelemetry collector for alerting.

**The project is archived.** Where `projectCoordinatorEnabled` was on, archiving stopped running work. Chats and tasks remained readable, also in projects archived earlier, but continuing them required unarchiving.

**A reminder comes due.** In tasks on the user's computer where scheduled tasks were allowed, users could ask Claude to remind them or check back later, and it went on in the same task at that time. If Claude was still working or waiting for an answer there, or Claude Desktop was closed, it did so later.